On a gym chain's class-booking site, the "Reserve" button does nothing when clicked. A QA agent on `claude-opus-5-5` takes screenshot after screenshot, and every image shows the same page.

Pixels don't reveal the cause here. The browser use tool (`browser_toolset_20260801`) offers `read_console` and `read_network`, optional members that stay off until enabled through `configs`. They let Claude find the script error behind an unresponsive button, or the failed request behind a spinner, without repeated screenshots.

The executor, meaning the application code that runs each call, should clean the logs first. The page controls these entries, and they often contain secrets such as tokens in request URLs. Redact any credential-like value that shouldn't enter Claude's context, and truncate very long entries before returning the result.